**A colleague told me Linked billing is generally available and the endpoints are frozen. True?**

**Answer:** Your colleague is mistaken on both points. Linked billing, which bills Claude API requests to a customer's Claude organization after they approve your OAuth app, has beta availability on the Claude API. Claude Platform OAuth is a Beta Service, meaning prerelease software, and Anthropic warns that it might not be suitable for production use. Its endpoints, parameters and behavior can all change during the beta, so nothing is frozen.

On the contractual side, the service is provided under your agreement with Anthropic, such as the Commercial Terms of Service, and under the Service Specific Terms. Weigh that status before committing a production launch to it.